To measure whether people notice a clearly dangerous command, one permission prompt per session was replaced partway through with such a command, and a research vendor recorded whether it was approved. No harm could follow, because the prompt's text was the only thing altered. The 1,053 paid professional testers coded in a dedicated test environment rather than their own codebases, aware of being evaluated but not of what was measured. Anthropic hired them through the vendor to compare human review with Claude Code's auto mode and published the results in August 2026.